Compliance that merges with security and becomes real-time and proactive is what Vanta's VP of Engineering, Iccha Sethi, called a shift-left approach when describing generative AI in compliance and security. In the workflows Sethi envisioned, agentic coding tools could fetch remediation instructions automatically or flag compliance issues. To move toward that, Vanta was, at the time of its Claude case study, exploring an extension to consumer-facing APIs and existing developer tools of its Model Context Protocol (MCP) server integration.